**Setting up a place for related chats in Claude**

To hold several chats with Claude under one heading, create a project first and then begin the chats inside it. Go to claude.ai/projects, or hover over the left side of the account and choose "Projects." In the upper right corner, click "+ New Project," then enter a name and description. A visibility choice follows on Team and Enterprise plans, plus any project tags (beta) that an Enterprise organization requires.